`CLAUDE_CODE_RETRY_WATCHDOG_MAX_WAIT_MS` was added in version 2.1.295 of Claude Code, Anthropic's agentic coding tool. It works alongside `CLAUDE_CODE_RETRY_WATCHDOG`, which is Claude Code's unattended retry mode. That mode waits out 429 and 529 errors, and the newer setting limits how long the waiting may go on.